**Can I release my Claude plugin to people outside my company, and would only paying business customers see it?**

You can submit a plugin you build to Anthropic's directory, and its reach isn't limited to business plans. Once the plugin is published there, people on Free, Pro, Max, Ultra, Team, and Enterprise plans can find it and add it.

Submitting doesn't list it immediately. Anthropic checks a plugin before it's listed in the directory, and every version of a listed plugin gets automated validation and a security scan. People can find and add yours only after it's published.